Async tools, which Anthropic released on December 9, 2026 for Claude Opus 4.8 and newer models, change what happens while a tool is running. A pending tool call no longer holds up the remainder of the task. If a build or a test run takes a while to finish, Claude can keep working during that time.